A genealogy service wants to process a large donation of scanned parish registers in stages: transcribe, cross-reference names, then assemble family trees. The developer has started sketching a job queue with a worker pool and a stage tracker, and has drafted an email asking whether her team qualifies for anything better.

The email is unnecessary. Dynamic workflows in Claude Managed Agents are on for every team. With this feature, the agent runs many agents in phases, and the whole job executes in the background as a workflow run.

She enables it on the agent, the stored configuration that her sessions reference:

```
multiagent: {type: "multiagent_20261001", workflows: {type: "enabled"}}
```

The agent's system prompt also needs a line saying when to start a run, for example when a whole batch of registers arrives. The run's progress shows up as `workflow_run.*` events.